A developer running a recipe-tagging service sets next month's budget on the assumption that calls funded by her Claude Ultra subscription sit outside her organization's spending ceiling. She expects only purchased credits to count against it.

That assumption is wrong. Claude Max, Ultra, and Team plans include monthly Claude API credits, delivered to a linked Claude Console organization, and these credits leave rate limits and spend limits working as before. Every request paid with them counts toward the organization's monthly spend cap. If her tagging jobs use $150 USD of the $200 USD Ultra credit, that $150 is counted toward the cap. She should therefore compare the cap with her total Claude API usage, including the part that her included credits paid for.